**Q: One of our project tag keys in claude.ai got archived. I'm assuming that means I can't look it up through the Claude API anymore, right?**

You still can. The Get Project Tag Key endpoint, `GET /v1/organizations/apps/project_tag_keys/{project_tag_key_id}`, retrieves a tag key whether it has been archived or not, so an archived key is fetched by its ID with the same call as any other. The returned object includes an `archived_at` field, which is a timestamp in the example response.

The usual conditions apply: an organization-level Admin API key with the `read:project_tags` scope, the beta header `anthropic-beta: ce-project-tags-2026-10-09`, and an eligible Claude Enterprise organization, since the Admin API for project tags is in beta for those organizations.